**Sync lag caveat in tres-asset-balance-validation**

The tres-asset-balance-validation skill in the TRES Finance plugin for Claude Code lists sync lag among its important caveats. Balances in TRES Finance reflect the last time TRES synced, which is not necessarily the moment the report is run. As a result, recent on-chain activity may show up as a discrepancy when the skill compares those balances with DeBank. Sync lag is also one of the topics covered in the report's Notes & Caveats.